The Risk Assessment and Assumption Analysis skill in Anthropic's Bio-Research plugin states its core principle in one line: "Don't avoid risk; befriend it." The skill does not set out to eliminate risk from a research project, because in its view risk-free projects tend to be incremental. What it aims for instead is to name each risk, put a number on it, and work steadily to chip away at it.